**Q: I'm building a Zoom app with Claude and keep guessing which OAuth scope each API call needs. Does the Zoom plugin have a lookup for that?**

Yes. The partner-built Zoom plugin in Anthropic's knowledge-work-plugins GitHub repository includes `skills/oauth/references/granular-scopes.md`, a set of tables that pair Zoom API endpoints with their granular OAuth scopes. The file credits developers.zoom.us/docs/integrations/oauth-scopes-granular/ as the origin of its content.

Scope names follow the pattern `product:action:resource`, and some carry an optional `:admin` or `:master` suffix. Take `cloud_recording:read:recording_settings:master`: the product is `cloud_recording`, the action is `read`, the resource is `recording_settings`, and the suffix is `:master`. That scope appears in the row for the "Get meeting recording settings" endpoint.